**I'm new to this. Can Claude's bash tool handle everyday coding chores like tests, builds and commits?**

Yes, development workflows are a common use. With the bash tool on the Claude API, Claude names a shell command and your application executes it in a persistent bash session. Typical commands look like these:

```bash
# Run tests
pytest && coverage report
# Build a project
npm install && npm run build
# Git operations
git status && git add . && git commit -m "message"
```

Git has a second job in long-running agent workflows: it can serve as a checkpoint-and-recovery mechanism, so the agent's work has saved states to return to.